An operations lead at a consulting boutique keeps an inventory of the software her consultants use. One of them wants to add an expert-research plugin to Claude, and she needs the complete list of actions it offers before she records it.

The plugin is GLG, and its Claude marketplace listing names 13 tools. In the listing's order, they are:

1. Download Call Transcript
2. Download Library Transcript
3. RSVP to Event
4. Expert Profile
5. Search Experts
6. Get Call Transcript
7. Library Event Details
8. Library Transcript
9. My Calls
10. Search Library
11. My Projects
12. Search My Calls
13. My Account

She can copy these 13 names into her inventory as written. The list appears under the "Tools" heading at claude.com/marketplace/plugins/glg.